**Glossary: terms in Asana's approach to AI agents**

These definitions follow Anthropic's September 29, 2026 article on Asana's human-agent teams.

**Work Graph®.** Asana's model that maps every task, project, goal, and conversation on a web of relationships, with defined owners, contributors, and dependencies. It came out of years of iteration, predating Asana's AI agents, on how to encode structure and accountability into teamwork.

**AI teammate.** Asana's name for its AI agents.

**Shared memory.** The feature that lets an AI teammate retain information from previous instructions, which multiple users can then reuse to complete tasks or jobs faster.

**Admins and editors.** The only people who can commit feedback to an agent's permanent memory, undo it, or delete from that memory. Anyone else may still give feedback, which applies only to the task at hand.

**Effective access.** What an agent can reach when someone puts it to work. Agents are subject to explicit access controls like human users, and Asana says they carry one more safeguard: effective access is bounded by the permissions of the person who triggers the agent. This allows broad access to public content while minimizing the risk of anyone accessing information the agent learned in a private context.

**@-mention.** A way to address an agent on a task. Chief Product Officer Arnab Bose used one when Asana's communications team asked him to review a briefing document for a speaking engagement. His short message asked the agent to factor in his talk track from an earlier talk, which was already in the Work Graph. A communications colleague could see the request and response and work with the agent at the same time.